Amazon Bedrock's `bedrock-mantle` option gives access to Claude on an inference stack that AWS operates, with the Messages API served at `/anthropic/v1/messages`. AWS is the data processor there, so it is the option to pick when AWS must be the sole data processor. Claude Platform on AWS, despite its name, does not satisfy that condition: Anthropic operates it and processes inference inputs and outputs. Features on `bedrock-mantle` follow the Amazon Bedrock release schedule. The data retention requirement for Covered Models, a group that includes Claude Opus 5.6, applies on both platforms.